# Glossary for teams adopting Claude Mythos 5.2

**Claude Mythos 5.2** (`claude-mythos-5-2`). The counterpart to Claude Fable 5.2, offered to organizations that have passed one of Anthropic's verification programs.

**Verification program.** The route to Claude Mythos 5.2 access; the Cyber Verification Program is one example. Confirm that your organization has access to Claude Mythos 5.2 before you edit any model ID.

**Prefix check.** A check that catches edits to earlier parts of a conversation. It fails when code changes `system`, `tools` or earlier messages mid-conversation and then sends thinking blocks back. Claude Mythos 5.2 responds to the failure with a 400 error. On Amazon Bedrock, that error is a breaking change from Claude Mythos 5.1. If your code makes such edits between requests, run the prefix check test with `claude-mythos-5-2` as the target model.

**Executor and advisor.** The two roles in the advisor tool, which is in beta. The executor is the model that runs the request, and the advisor is the model named in the advisor tool definition. When Claude Mythos 5.2 or Claude Fable 5.2 executes, the advisor's `model` must be `claude-mythos-5-2` or `claude-fable-5-2`. A Claude Mythos 5.1 or Claude Fable 5.1 advisor gets a 400 error. Updating the advisor's `model` is an edit to `tools`, so do it in new conversations.

**`computer_20251124`.** The earlier computer use tool. With Claude Mythos 5.2 and Claude Fable 5.2 it still works on Amazon Bedrock. On every other platform, a `tools` entry of this type is rejected with a 400 error.

**`computer_toolset_20260801`.** The toolset through which Claude Mythos 5.2 and Claude Fable 5.2 support computer use, replacing the earlier tool. Declaring it is half the change: the agent loop also has to be updated for the toolset.